Deciding which machines to lock out draws on more files than the figures do in Anthropic's Claude for Manufacturing plugin. Figures take a single file for each kind of export (for maintenance, the newest), but the morning-plant-pulse engine scans all downtime, maintenance and output files for this list. A downtime or maintenance export that is absent, unreadable, empty or possibly not last night's shows up in `cannot_tell`. With `assets`, `down` and the standing line `always`, it forms the `lockout` key of `pulse_model.json`, which opens both page and reply on each run in the wording of the engine's `safety:` lines.